**I thought the financial-statements skill in Anthropic's finance plugin only produced P&Ls. Does it have anything for balance sheets or cash flow?**

It has material for both. The workflow of the financial-statements skill, part of the finance plugin in Anthropic's knowledge-work-plugins GitHub repository, walks through income statement generation, but the skill also carries supporting reference material. That material includes GAAP notes on cash flow statement presentation (ASC 230 / IAS 7), a balance sheet reference format, and a cash flow statement reference format built on the indirect method. Two lists accompany them: eight common period-end adjustments and six reclassifications. The skill states that it does not provide financial advice and that qualified financial professionals should review all statements before they are used in reporting or filings.